**Worked example: from one scrape to a reusable agent with Nimble**

Suppose an analyst has installed the Nimble plugin from the Claude marketplace and wants product data from a shop page. The first request is ad hoc. The analyst gives Claude a URL and writes, "scrape the product listings from this URL".

A one-off fetch like this falls to Web Expert, Nimble's skill for immediate retrieval. The results come back as a structured data table. If the page proves difficult, Web Expert's render-tier escalation applies automatically.

Later the analyst finds that the same data is needed regularly, and asks Claude to build a reusable extractor. The request follows the pattern of Nimble's own example, "build an agent to extract job listings from LinkedIn", with the shop's products as the target. This is work for Agent Builder, the skill for creating, refining and publishing extraction agents.

Agent Builder searches existing agents first. The analyst can test the agent interactively, looking at schema previews, refine it, and publish it. If the job grows to a large-scale run of 50+ items, Agent Builder can generate a batch script for it.

The finished agent automatically becomes available to Web Expert. What began as ad-hoc extraction has become a repeatable pipeline, and that pipeline's agent is now within reach of the skill that handled the first request, which completes the feedback loop that Nimble describes.